The Zoom plugin's `scribe` skill for Claude makes two recommendations about Zoom AI Services Scribe fast mode, the synchronous single-file transcription call. Hosted UIs should prefer an async request/polling wrapper around fast mode instead of holding the browser open for the full upstream response. Larger or less predictable media should go to batch mode, which runs asynchronous jobs, even when the file is still within the formal fast-mode size limit.